For a university coding course, instructor Lucía is setting up a tutoring agent. It should be able to run students' programs, but she wants the students to make every file change themselves.

She configures this in `anthropic_beta_agent`, the resource for a Claude Managed Agents agent in the Anthropic Terraform provider, now in public beta. Under `tools.agent_toolset_20260401.configs`, the list of per-tool overrides, the `bash` and `edit` blocks each have an optional Boolean named `enabled`. It sets whether that tool is enabled and available to Claude. It also overrides the setting in `default_config`, the default configuration applied to all tools in the set, so her per-tool choice takes priority over the default. Lucía turns `bash` on and `edit` off, and she reviews the set's other tools, such as `write`, separately.

```terraform
resource "anthropic_beta_agent" "tutor" {
  model = { id = "claude-opus-5-5" }
  name  = "Course Tutor"
  tools = [{ agent_toolset_20260401 = {
    configs = [
      { bash = { enabled = true } },
      { edit = { enabled = false } },
    ]
  } }]
}
```